**Q: I've worked sales queues for years and we always escalated emergencies even when the fit was shaky. I take it the speed-to-lead skill in Anthropic's Small Business plugin works the same way?**

It does. One of the skill's sorting rules is "Urgency beats fit for routing." It gives the two factors separate jobs: fit determines what to say, and urgency determines how fast a human sees the inquiry. The skill's example is a marginal-fit inquiry that says "our unit failed and we open tomorrow." That inquiry is sorted as Hot, the bucket whose action is to route it to a human now, even though it only marginally matches the owner's profile.